A summary of clicks, impressions, click-through rate (CTR) and average position across comparable periods can be produced from a Search Console Performance export or from an authorized report. Within the Google Search Console – Automations.app plugin, which the Claude marketplace on claude.com lists with 12 read-only skills, that summary is the work of `gsc-performance-baseline`.